**Is it safe to loop over every ID in the idle event and confirm them all?** I assumed that list contains approvals only.

It contains more than that. When a Claude Managed Agents (beta) session has nothing else to do and a call is still waiting, it emits `session.status_idle` with `stop_reason.type` set to `requires_action`. The `stop_reason.event_ids` array lists the calls waiting on you, and that includes custom tool calls that need a custom tool result.

Take your IDs from the array, then send `user.tool_confirmation` only for calls whose `evaluated_permission` is `ask`. Confirming any other event returns a 400 error. In sessions with async tools the idle event might never come, so answer those calls from their tool-use events.